# Decision Guide: Matching Zoom Meeting SDK Web Symptoms to Causes

A Zoom Meeting SDK Web integration that misbehaves can be triaged with `RUNBOOK.md`, the "Meeting SDK Web 5-Minute Preflight Runbook" in the partner-built Zoom plugin for Claude, found in the anthropics/knowledge-work-plugins repository on GitHub. The runbook is intended for use ahead of deep debugging. Following it is a recommended convention; the file is not a required part of the skill, whose entrypoint is `SKILL.md`.

## First, probe

Three quick probes come before the decision tree:

- Does initialization and authentication succeed before a join or start is attempted?
- Does the join/start flow complete once on the target platform, with no stale state?
- Do the core media controls, meaning audio, video and share, respond to the expected events?

## Then, choose a branch

| Symptom | Where the runbook points |
|---|---|
| 401 or signature errors | Backend signature claims, time skew, or an app credentials mismatch |
| UI loads but cannot join | Wrong role, ZAK or password field, or invalid meeting data |
| Random event behavior | Listeners attached multiple times or detached too early |

**For a 401 or signature error,** inspect the claims in the signature that your backend generates, check for time skew, and confirm that the app credentials match.

**When the interface appears but the join fails,** review the role, the password field and the ZAK (the credential used for host start flows when needed), and confirm that the meeting data is valid.

**If events seem random,** look at how listeners are managed. The runbook names two causes: attaching them more than once, and detaching them too early.